At https://platform.claude.com/docs/en/about-claude/model-deprecations sits the Claude Platform page called "Model deprecations", which tracks lifecycle status for every Claude model. Its coverage is not limited to one model family, so Claude Haiku 5.5, Claude Sonnet 5.6 and Claude Fable 5.2 can all be looked up there. Claude Mythos 5, released June 9, 2026, shows what such a status looks like: it is Active, with the condition that verification is required, because only organizations verified through Anthropic's verification programs can use the model.